Text pasted into a Claude Code prompt does not drop out after one reply. All of it stays in context for the rest of the session, and earlier messages are resent on every turn. A developer who needs help with one function in `auth.ts` can avoid carrying the whole file by pointing at it: "look at the `validateToken` function in `src/auth.ts`". Mentioning the bare path, with no @ in front of it, lets Claude open the file and read only what is relevant. This habit is called referencing a file by path.